Why would a task still fire on schedule once its project has been deleted? In claude.ai's new projects experience, removing the project stops only part of its scheduled tasks, and others can carry on. The fix lies with the task's owner, who can delete it in claude.ai. This is a known limit of Delete project, the Compliance API endpoint that Claude Enterprise organizations use for project removal.